**I've supervised clinic students for years and want them writing their own letters. What exactly happens if I set the client-letter skill to `teach`?**

With `pedagogy_posture` set to `teach` in your supervisor guide, the `client-letter` skill in the legal-clinic plugin of anthropics/claude-for-legal tells Claude not to produce the letter at all. The student is asked to draft it, and Claude's instructions are to give feedback and to pose leading questions when the student gets stuck. A model paragraph appears only after two attempts, and it covers only the section the student is struggling with. The skill also directs Claude to track what the student got right and wrong, so that you as supervisor can see their progress.